The hand-back stage of `/claude-api hillclimb`, the workflow that iteratively improves a Claude-powered app against a fixed eval, begins when the loop ends and follows a set order. First, the codebase is placed at the version that won on test. Next, `narrative.md` gets its last rewrite, with the final status table and an executive summary. Then `report.html`, which holds per-case detail, is regenerated a final time using either the full builder or the lite builder.